**Copied activities in the Compliance API feed**

A copy, in the feed returned by the Claude API's `GET /v1/compliance/activities`, is the per-organization record of an activity that applies to several organizations. Some sign-in, failed sign-in and sign-out activities are of this kind, as are some changes to the parent organization's security settings. The feed records one copy for each organization the activity applies to. Every copy has its own `id`, and its `organization_id` and `organization_uuid` identify the organization it was copied to.